**Why a new self-hosted Claude Managed Agents Compose stack may not start**

After a Docker Compose upgrade, self-hosted Claude Managed Agents runs from the directory where you placed the new archive, so choose a permanent one. Even in the right place, the stack won't start if the files were extracted in a shell whose umask was stricter than `022`. Operators with such a umask should loosen it ahead of extraction by running:

```bash
umask 022
```